**We haven't configured any telemetry destination with Anthropic. Can our MCP server still get trace context from the Claude API, or is that a prerequisite?**

A destination (an OTLP endpoint that the API exports spans to) is only one of two triggers. The Claude API includes a `traceparent` in `params._meta` of its requests to your MCP server when either holds: your API request carries a `traceparent` header, or a destination receives that request's spans. Sending the header is enough.

Sampling is preserved too. When the header's sampled flag is off, the API passes the `traceparent` along anyway with the flag unchanged, which lets your server decide whether to record its own spans. This applies to servers connected with the Messages API's MCP connector or the Managed Agents MCP connector.